**Official Zoom Video SDK samples for the UI Toolkit and the auth endpoint**

Beyond the samples for vanilla JS/TS, React, Next.js and Vue/Nuxt, the Zoom plugin for Claude records two more official Zoom Video SDK repositories, both on the `main` branch. A developer looking for an Auth Endpoint example is sent to zoom/videosdk-auth-endpoint-sample. Someone working with the UI Toolkit in React is sent to zoom/videosdk-zoom-ui-toolkit-react-sample.